**Your effort goes into execution, not parameter definitions**

Other tools on the Claude API ask you for an input schema. Desktop control skips that step: the definitions of what a click, a scroll or a zoom accepts are already part of Claude's model and aren't open to change. The development work lies in preparing a display, writing action handlers, processing the tool calls in each response, and wrapping those in an agent loop. A tool arranged this way is described as schema-less, and the computer use tool (`computer_toolset_20260801`) is one.